The Cloudflare connector is a listing in the Claude marketplace on claude.com. Its stated purpose is building websites and applications and managing a Cloudflare account. Once it is added to Claude, a user can work with the whole Cloudflare API from inside Claude, so both the building work and the account management happen through Claude.